Unencrypted MCP requests can appear on your internal network even though a Claude Enterprise MCP tunnel encrypts traffic from Anthropic to your proxy. The proxy decrypts each request, and on an `http://` route it passes the request to the Model Context Protocol (MCP) server with no encryption. Where that hop needs to be encrypted, add a certificate authority (CA) setting in the proxy settings and use `https://` routes, which depend on that setting.